**Q: I'm starting a `.claude/approvals.yml` from a blank file. What's the least I have to put at the top level?**

A: The Claude Approvals policy file, which says who has to approve a pull request and when Claude may approve it, requires two top-level keys. `version` is the schema version, written as the bare number `1`. `rules` is the list of rules, and their order doesn't matter.

```yaml
# .claude/approvals.yml
version: 1
rules:
  - purpose: "Every change takes one person."
    paths: ["**"]
    verdict: { claude: comments, seats: 1 }
```

Four more keys are optional at that level: `mode`, `nested`, `run`, and `locals`, the last being a map of names to values you want to reuse. Write keys in lower case, because Approvals refuses a file that has an unknown key.